Kwame has cloned an example of multi-agent code review and wants to know three things before editing it: where the order of steps is defined, where each agent's input comes from, and where the single-session variant lives.

In the `pr-review-crew` quickstart of anthropics/claude-quickstarts, each question has its own file.

`pipeline.py` holds the crew's steps, their setups and the command line. A setup is a named choice passed with `--setup`, such as `cheap` or `thorough`, and there are six. Kwame runs this file from his repository's root:

```bash
python /path/to/pipeline.py --repo . --base origin/main --head HEAD
```

`repo.py` handles the pull request, its copies, its diff and settings, and what each agent reads, so that is where he traces an agent's input.

`solo.py` is the one-session setup.